A machine shop runs its toolpath-checking agent's jobs on the shop's own server. Two Python modules in the codebase obtain the process that picks up those jobs in different ways, so a developer has started an adapter class to give "both kinds" a common interface.

The adapter is unnecessary. For self-hosted environments in Claude Managed Agents (beta), there is one worker class, `EnvironmentWorker`, and two routes to it. One is importing the class directly. The other is calling `client.beta.environments.work.worker(...)`, a factory that returns the same class.

```python
from anthropic.lib.environments import EnvironmentWorker  # direct import

worker = client.beta.environments.work.worker(...)        # factory, same class
```

Code written against `EnvironmentWorker` therefore handles a worker from either module. The factory sits in the `environments.work` namespace, which also holds the client methods `poller`, `stats` and `stop`.